A graduate student's thesis will set health measures in several states side by side and follow them over time. Before installing anything, he wants to see exactly what operations a data plugin exposes. The PopHIVE Public Health Data plugin in the Claude marketplace, which gives access to near real-time public health data from PopHIVE dashboards, provides five tools:

- `filter_data`
- `compare_states`
- `time_series_analysis`
- `get_available_datasets`
- `search_health_data`

Going by their names, `compare_states` and `time_series_analysis` correspond to the two halves of his project, the comparison between states and the change over time. The plugin's listing on the Claude marketplace gives these five names under the heading "Tools", and the same page carries the "Add to Claude" link for installing it.